**Q: We're skipping the SDK and implementing Zoom RTMS by hand over WebSockets. Am I right that the environment variables have different names in that case?**

Yes. For a manual, non-SDK implementation of Zoom Realtime Media Streams (RTMS), the `zoom-rtms` skill in the partner-built Zoom plugin lists three variables that start with `ZOOM_` instead of the SDK's `ZM_RTMS_` prefix:

```bash
ZOOM_CLIENT_ID=your_client_id
ZOOM_CLIENT_SECRET=your_client_secret
ZOOM_SECRET_TOKEN=your_webhook_token   # For webhook validation
```

`ZOOM_CLIENT_ID` and `ZOOM_CLIENT_SECRET` carry the client credentials. `ZOOM_SECRET_TOKEN` is a separate value: it is the webhook token, and its job is webhook validation.